**Resuming a Claude Code session in the background without a silent copy**

Silent duplicates of resumed sessions ended with Claude Code 2.1.257, dated September 1, 2026. Provided no process was running a session, sending it to the background kept the original session ID and carried on from there. Any copy that did get created was reported to the user rather than hidden. The command affected combines the resume and background flags:

```
claude --resume <session-id> --bg
```